**Q: Someone in our review kept saying "D7" and "D90." What are those, and what does each tell me?**

They are retention timeframes. The metrics-review skill in Anthropic's product-management plugin defines retention as the percentage of users who started in period X and are still active in period Y, and it ties each common timeframe to a question. D1, the next day, asks whether the first experience was good enough to come back. D7, one week, asks whether the user established a habit. D30, one month, asks whether the user is retained long-term. D90, three months, asks whether this is a durable user.